A holding company's monitoring tool polls each linked subsidiary daily. One that always answered has now come back "not found" for several days, and the on-call developer is unsure whom to ask.

In the Claude Compliance API's daily Security posture check, an organization that has returned a 200 from the Security posture endpoint and then returns a 404 on several runs in a row needs a person, once. First, ask someone with access to the Security posture page whether the page was turned off for that organization. If it was not, contact your Anthropic representative.

Several causes are possible: the organization might have been deleted, or your access, Security posture, or the endpoint might have ended for it. This case differs from an organization that the endpoint does not serve, which returns a 404 on every run.